**Ordering and updating requests to Claude for cache hits**

A developer who wants more prompt cache hits with Claude can place unchanging material, like the tools and the system prompt, at the start of each request. When something needs updating, the developer can leave the prompt unedited and append a `<system-reminder>` in the messages. Anthropic's article on agent harness design, published April 2, 2026, gives both practices names. The ordering rule is "static first, dynamic last," and the update rule is "messages for updates."